**Proposal: an edge relay that streams Claude's output to a web page**

*Goal.* Our web page should show progress while `claude-opus-5-6` answers, and visitors should be able to stop an answer midway.

*Placement.* The Anthropic TypeScript SDK (`@anthropic-ai/sdk`) will not be loaded in the page. Its browser support is switched off by default to keep API credentials from being exposed, so the page talks to a relay that we host, and the relay calls the Claude API. Cloudflare Workers and Vercel Edge Runtime are both supported hosts. Nitro qualifies too, at v2.6 or greater. Should we want an edge runtime outside the supported list, the route is to open or upvote an issue at github.com/anthropics/anthropic-sdk-typescript.

*Streaming style.* The SDK streams over Server-Sent Events (SSE) and has two entry points. `client.messages.stream(...)` adds event handlers and accumulates the message. `client.messages.create` with `stream: true` hands back nothing more than an async iterable of events and builds no final message object, which makes it the lighter option on memory. A relay forwards events and never needs the assembled reply, so we pick the second.

```typescript
const stream = await client.messages.create({
  max_tokens: 1024,
  messages: [{ role: "user", content: question }],
  model: "claude-opus-5-6",
  stream: true
});

for await (const messageStreamEvent of stream) {
  if (visitorStopped()) break;
  forward(messageStreamEvent);
}
```

Here `client` is an `Anthropic` instance, while `question`, `visitorStopped` and `forward` are our own code.

*Cancellation.* The `break` above cancels the stream from inside the loop. Code elsewhere in the relay that holds the `stream` object can get the same result with `stream.controller.abort()`.